**Q: A colleague told me the art that comes out of the algorithmic-art skill is supposed to be one file I can simply open, with nothing to install. Is she right?**

She is. The algorithmic-art skill in the anthropics/skills repository asks Claude to build one HTML artifact containing p5.js (loaded from a CDN, a content delivery network), the algorithm, the parameter controls and the UI. That file is meant to work immediately in claude.ai artifacts or in any browser, with no setup required. The skill marks this as critical: everything must be inline, with no external files and no imports. The single exception is the p5.js CDN, from which the page loads p5.js.